When a Claude API request needs an undocumented parameter, a PHP application can still send it through the Anthropic PHP SDK, on any endpoint. Spell each key the way the API does (`max_tokens`, for instance) and pass it in `requestOptions`. The class is `Anthropic\RequestOptions`: query values go in `extraQueryParams`, body values in `extraBodyParams`, and headers in `extraHeaders`.

```php
use Anthropic\RequestOptions;

$options = RequestOptions::with(
    extraQueryParams: ['my_query_parameter' => 'value'],
    extraBodyParams: ['my_body_parameter' => 'value'],
    extraHeaders: ['my-header' => 'value'],
);

$client = new Client();

$message = $client->messages->create(
    maxTokens: 1024,
    messages: [['role' => 'user', 'content' => 'Hello, Claude']],
    model: 'claude-opus-5-6',
    requestOptions: $options,
);
```